**Checking the effect of a change to browser members**

After enabling optional members or disabling some with `configs`, a developer may want the real token number instead of the approximate 6,600 default. An advance estimate is available from the token counting endpoint, and the precise figure is reported in the response's `usage` once the request has run. These two sources cover any Messages API request that includes Claude's browser use tool, `browser_toolset_20260801`.